**Summary is the newest thing I received, so it goes last in `messages`, just before the user's next question. Correct?**

It goes first. With keep-tail compaction on the Claude API (beta, header `compact-2026-09-04`), the summary stands in for the older turns, so the request after compaction is ordered like this:

1. The compaction block that the API returned.
2. The turns you kept out of the compaction request.
3. The new `user` message.

Send the kept turns exactly as they stand in your history. That includes their thinking blocks, so don't remove or rewrite anything in them. If you summarized turns one to five and kept six and seven, the request holds the block, turn six, turn seven and then the question that opens turn eight.